**I assumed cancelling a beta message batch in Anthropic's Go SDK just meant calling `Delete` on it. Are those really different things?**

They are two separate methods in anthropic-sdk-go, each with its own endpoint, params type and return type. `client.Beta.Messages.Batches.Cancel` sends POST /v1/messages/batches/{message_batch_id}/cancel and returns the batch as `*anthropic.BetaMessageBatch`. `client.Beta.Messages.Batches.Delete` sends DELETE /v1/messages/batches/{message_batch_id} and returns `*anthropic.BetaDeletedMessageBatch`.

```go
// cancelBody is an anthropic.BetaMessageBatchCancelParams
batch, err := client.Beta.Messages.Batches.Cancel(ctx, messageBatchID, cancelBody)

// deleteBody is an anthropic.BetaMessageBatchDeleteParams
deleted, err := client.Beta.Messages.Batches.Delete(ctx, messageBatchID, deleteBody)
```

Each call takes a context, the batch ID string and its params struct, and returns an error as the second value. To cancel a batch, call `Cancel`.